**Half my batch looks done, so are results ready?**

*It's been a while since I submitted a Message Batch to the Claude API, and surely many of the requests are through by now. What signal says the results can be collected, and where do I look for it?*

Look at the batch's `processing_status` field. A new Message Batch begins at `in_progress`. The field switches to `ended` only once every request in the batch has finished processing, and that switch is the signal that results are ready.

Two places show the batch's state. In a browser, open the Console at https://platform.claude.com/workspaces/default/messages/batches. From code, call the retrieval endpoint, `messages/batches/retrieve`, with the batch's `id` and read `processing_status` from the response.